Leaving a field blank is acceptable when Claude reads a bill, but making up a value is not. The rule covers line items (description, quantity, unit price, extended amount) and the money figures: subtotal, tax, freight or delivery, and total. It also covers the printed vendor name with its matching ledger record, invoice number, invoice date, PO number, and due date, for which terms stand in if only terms are printed. Remit-to details join the list whenever they differ from the vendor on file. This extraction list belongs to ap-processor, a skill in Anthropic's Small Business plugin.